**Do I need a patent number to search with the Clerq MCP?**

No. The Clerq MCP, a patent retrieval and analysis plugin in the Claude marketplace, accepts two kinds of query: natural language and patent numbers. A researcher who has only an idea in mind can describe it in ordinary words, and a researcher who already holds a patent number can use that number as the query. Either form is a valid way to search for patents. The plugin's tool list includes one named `natural_language_patent_search`, and the listing describes Clerq's proprietary search engine as semantic.